**Looking up one Connector by its ID**

When the ID of a Connector is already known and only that Connector is wanted, the beta Organization API on the Claude Platform offers a direct lookup. The ID is appended to the connectors path and the request is sent with GET:

```
GET /v1/organizations/connectors/{connector_id}
```

Here `connector_id` stands for the ID of one of the organization's own Connectors. The API reference calls this operation Get Connector.